The `anthropic-organization-id` header is a response header that the Claude API attaches to all of its responses. Its value is the ID of the organization associated with the API key used in the request. Anthropic added the header on February 10, 2025, and because it accompanies every API response, it is not limited to one endpoint.